**Should I append the partial block to my conversation before resuming?**

*My instinct with Claude's Resumable Messages is to take whatever is in `incomplete_content` and add it to the assistant message, so nothing gets lost. Correct?*

No. Items from `incomplete_content` must not go back in `messages`. In the Resumable Messages beta, that field shows the block that was unfinished when the response stopped at `max_tokens` or the server timeout, and it is purely informational. Your resume logic can ignore it entirely.

Finished blocks live in `content`, and the resumption token lives in `stop_details.resumption` when its type is `available`. If you stream, you'll see that the resuming request sends the unfinished block again from its start.